Webhook-driven wake is a way to run the worker for a Claude Managed Agents self-hosted sandbox, an environment created with `config.type: "self_hosted"` in which tools execute on infrastructure you control. It replaces the always-on worker, the `EnvironmentWorker.run()` loop that polls Anthropic's work queue until cancelled. Under webhook-driven wake, the worker begins processing the queue only after a `session.status_run_started` webhook reports that a session run has started, and it stops polling once the queue is empty.